The Conviso MCP Server, a plugin in the Claude marketplace that exposes the Conviso Platform to Model Context Protocol (MCP) clients, lists two metrics tools and one date tool among its tools:

```
get_mttr_over_time
get_overall_risk_score_history
get_today_date
```

The first is named for the MTTR metric over time and the second for the history of the overall risk score. The third is the date tool.